**Q: Can I model each control from the Compliance API's Security posture endpoint as a pass/fail boolean?**

A boolean loses information. For every control (a recommended setting or practice) that the results endpoint lists, you get `id`, `display_name`, and `rating`, and `rating` has four possible values:

- `passed`
- `failed`
- `not_attested`: a manual control, one that a person must assess, with no attestation in effect
- `descriptive`: reported but not rated

An attestation is a person's recorded statement about a control. Don't treat the response as a full copy of what admins see, either. It omits some controls and some attestations, so it can differ from the Security posture page in claude.ai and from the Activity Feed.